**Decision guide: scoping the Compliance API remote session list**

`GET /v1/compliance/apps/sessions/remote` lists session metadata for Claude Enterprise organizations, including cloud Cowork sessions and Claude Tag sessions. The right filter depends on what the list must contain.

*Everything the key can see.* Send no scope parameter. The default is organization-wide, covering each claude.ai organization readable by the Compliance Access Key.

*Some organizations only.* Pass `organization_ids[]`, which accepts up to 500 values.

*Particular people.* Pass between 1 and 10 `user_ids[]` values, taken from List organization users. This filter compares against the user who owns the session. A session has exactly one kind of owner, a user or an agent, so setting `user_ids[]` removes every agent-owned session from the results.

*Claude Tag sessions started by a Slack mention.* Leave `user_ids[]` off, because an agent-owned Claude Tag session never matches it. On agent-owned sessions `user` is `null` and `agent_id` holds an ID beginning with `cagt_`. The `started_by_user` field names the human who started the session when one is recorded. It can be `null` on a Claude Tag session, so it does not attribute every session to a person.

*Cloud runs of a Cowork scheduled task.* Each run happens in a session whose owner is the task's owner. When a user created the task in Cowork, the sessions are user-owned, and a `user_ids[]` filter naming that user finds them. Take care when adding a date range: a run either starts a session or continues an existing one, and a continued session's `created_at` is the time the session began, not the time of the run.